**Can a project thread in Claude Code pull in any repo it wants mid-task?**

Only one that meets the usual requirements. In Claude Code Projects, which is in public beta, a cloud thread (the cloud session Claude starts for a task) can add a repository to itself when its task needs one the project doesn't have. That repository needs the same two prerequisites as a repository added to the project itself:

1. The Claude GitHub App is installed on it.
2. Your GitHub account has push access to it.

If you expect threads to reach for a repository later, check both conditions ahead of time. Leaving a repository off the project doesn't relax either one.